**Our settings screen needs a dropdown of Claude models. `client.Models.List()` gives me something called a page, so am I writing my own paging loop in C#?**

No loop of your own is needed. In the Anthropic C# SDK, the Models API call `client.Models.List()` returns a page object, and that object's `Paginate()` method walks all results across pages. Consume it with `await foreach`. Each item's identifier is in its `ID` property, with both letters capitalized.

```csharp
var page = await client.Models.List();
await foreach (var m in page.Paginate()) { Console.WriteLine(m.ID); }
```

Here `client` is an `AnthropicClient`. For the dropdown, replace the `Console.WriteLine` call with code that adds `m.ID` to your list of options.